A voice kiosk in a hardware store answers quick questions such as which aisle holds hinges. Its logs sometimes show this, and the developer has been recording it as a clean pass:

```json
"diagnostics": {"cache_miss_reason": null}
```

That reading is wrong. Cache diagnostics on the Claude API compares a request with the earlier one named in `previous_message_id`, and this value means the comparison was still running when the response was serialized. It can occur when the response starts very quickly. It is distinct from `"diagnostics": null`, which appears when nothing diverged before the last cache breakpoint, when the request omitted the object, or on a first turn.

Treat the pending value as inconclusive: it shows neither a match nor a change. Log it under its own label, keep passing the latest response `id` forward, and check the next turn's result.